**Does the reasoning summary come after the answer, like a footnote?**

*Q: I pictured Claude answering and then explaining itself. With `display: "summarized"`, is that the streaming order?*

It's the reverse. In Anthropic's Python streaming example on `claude-opus-5-6`, when Claude thinks, the `thinking` block streams first and the `text` block second. A program that prints each block's type as a label produces output shaped like this, where the summary wording is only illustrative:

```text
[thinking]
Compare both orders. Discount first gives $75.00, and coupon first gives $78.75. Add 8% tax to the lower one.
[text]
**Apply the 25% discount first, then the $15 coupon.** You'll pay **$81.00**. ...
```

Keep in mind that the thinking block is optional. Claude can skip it, and the stream then starts at `[text]`.